The logs of a birdwatching app show two Claude calls for every photo a member submits. The cause is in the Python code: it was adapted from Anthropic's vision example for `claude-opus-5-6`, and both halves were kept, one labeled as a base64-encoded image and one as a URL-referenced image.

Those halves are alternatives. The example makes two separate Messages API requests with the same image only to demonstrate both source types, and application code should send just one. The developer chooses a `source` object and deletes the other request:

```python
# Either this, where image_data is the base64-encoded picture:
source = {"type": "base64", "media_type": "image/jpeg", "data": image_data}

# Or this, when the picture has a web address:
source = {"type": "url", "url": "https://example.com/heron.jpg"}
```

If members upload photos straight to the app's server, `base64` fits. If the photos are already hosted at an address, `url` avoids the encoding step.